**Briefing: identity, credentials and permissions in Claude Code 2.1.233 and 2.1.234**

*Windows paths.* Claude Code 2.1.234 made five kinds of file access reject Windows NT-namespace paths, which are the paths written with `\??\`: remote file reads, session restore, CLAUDE.md includes, workflow scripts and file uploads. The changelog describes this as hardening the remaining pre-approval file accesses against the NTLM credential-leak vector.

*Account email.* From 2.1.234, Claude Code tells Claude to use the account email only to identify the user, and not to send it to unrelated services unless the user asks.

*Account switches.* Remote Control connects a session to clients such as a phone or claude.ai/code. Since 2.1.234, signing the computer in to a different claude.ai account or organization stops the running session within seconds and says why. Previously a misleading HTTP 404 appeared hours later. Effort picks made on a phone or on claude.ai/code also began applying to terminal- and Desktop/VS Code-hosted sessions, with the session publishing its effort level to connected clients.

*Identity at the gateway.* Version 2.1.233 added `forward_user_identity`, an opt-in apps gateway setting on Anthropic upstreams. It sends the signed-in user's identity as headers so that a proxy behind the gateway can attribute spend per user. In addition, 400/413 errors from Vertex, Foundry and Claude Platform on AWS upstreams began carrying the upstream's own message, which fixed a bug with auto-compact on the apps gateway.

*Bash permissions.* The 2.1.232 permission changes for Cygwin-style symlinks on Windows and for input redirections (`< file`) were reverted in 2.1.233; the changelog said a narrower version would return in a later release. A 2.1.232 regression on Windows was fixed as well: auto mode had repeatedly stopped for manual approval on ordinary `cd <dir> && <command> > file` Bash commands.